A regular expression that pulls step names out of Claude's streamed status text rests on details that aren't stable. The phrasing can shift, the count of lines can differ, and the language itself can change. For that reason, code built on the Claude Messages API should display such lines without interpreting them. The lines are thinking titles, the beta output produced when a streaming request sets `thinking.display` to `"titles"`.